An apartment-management company is tuning a tool that sorts tenants' repair requests. Its developer wonders whether every round of evals should come with a custom web page, although a colleague already browses results happily in a viewer she has used for years.

For Claude Platform's hillclimb report tooling, the default is no custom page, since the builder's `report.html` is the deliverable. Writing one is warranted in two cases only: a guide calls for it, or someone asks for content that `report.html` does not show. With the lite report, such content means a chart, the diff on the page or a dashboard.

When the person asking already has a viewer they like, as the colleague does, that viewer is used instead. If she later asks for a chart that neither offers, the developer builds the chart alone and links to `report.html` for everything else.